Once the plan is approved, `ant apply` reports that the agent exists:

```text
± Name                    Status
+ ./agents/summarizer.md  created    agent_011CYm1BLqPXpQRk5khsSXrs
```

This line confirms that the Markdown file became an agent resource in the Claude API, with its frontmatter as the configuration and its body as the system prompt. Running that agent is the next step, and Claude Managed Agents calls the mechanism a session: the developer starts one to run what was applied. `ant apply` needs version 1.30.0 or later of the `ant` CLI.